Can Claude Opus 4.8 advise Claude Sonnet 5.5? It cannot: the Claude API answers that combination with a 400. The same holds for Sonnet 4.6, Claude Sonnet 5, Claude Opus 4.6 and Claude Opus 4.7 whenever Claude Sonnet 5.5 is the executor, the model running the request. The setting to inspect is the `model` field of the advisor tool, which must not name any of those five models under this executor.